**Putting a key file into a Claude Tag credential request**

A Google Cloud key file is itself JSON, but it should not be pasted into an add-credential body as a nested object. Its text has to arrive as a single JSON string. With curl reading the body from a heredoc (`-d @- <<EOF`), `jq` handles the conversion: write `"key": $(jq -Rs . key.json)`. The string requirement covers two fields in the Claude Tag API (beta, for organizations on a Claude Enterprise plan): `private_key` on the `oauth2_jwt_bearer` type and `key` on the `gcp_service_account_key` type.